**Decision guide: can the RBAC Group list answer your question?**

The Claude Code Managed Settings API (beta, Claude Enterprise organizations only) has an endpoint that lists RBAC Groups, meaning role-based access control groups, that have Claude Code managed settings. With an organization-level Admin API key scoped to `read:claude_code_managed_settings`, the call is:

```bash
curl https://api.anthropic.com/v1/organizations/claude_code/managed_settings/rbac_groups \
    -H 'anthropic-version: 2026-10-21' \
    -H 'anthropic-beta: ce-claude-code-managed-settings-2026-10-06' \
    -H "Authorization: Bearer $ANTHROPIC_API_KEY"
```

**"Which group ranks highest?"** The list answers this. Results are sorted by precedence, so the first entry of the first page is the highest-ranked group.

**"Which groups left settings behind after deletion?"** The list answers this too. Filter for entries whose `rbac_group_status` has the `type` value `deleted`. Such settings keep their place in `rbac_group_order`, although no member matches them.

**"What settings does a given group have?"** The list does not answer this. An entry is a summary of ID, status and timestamps.

**"When did this group first get its settings?"** The list cannot settle this reliably. The `created_at` field, in RFC 3339 format, marks when the settings document in use by the group was first stored. That can predate the moment when the group got its settings, and the value is replaced if the group gets another document.

**"Does the top entry apply to anyone?"** Check its status before assuming so. A deleted group can still appear in the order while its settings match no member.